A customer support platform has home-made logic that hands a conversation to a different Claude model partway through, depending on how hard the ticket looks. The engineers are adding Claude Fable 5.2 to the mix and plan to keep Claude Fable 5.1 as a backup.

This routing needs a review during migration. Thinking blocks are the parts of a response that hold the model's reasoning, and most models can't read the ones that Claude Fable 5.2 produces. A switch from Claude Fable 5.2 back to Claude Fable 5.1 drops those blocks without an error, so watching for failed requests won't reveal the loss.

The engineers should list every handoff that their router or fallback can make and check which of those switches keep the reasoning. That check matters wherever a conversation containing Claude Fable 5.2 turns moves to another model.